**Publishing a revision of an existing skill**

Daniel, a teaching assistant who codes tools for his chemistry department, has improved a skill that already exists. He wants to add the improvement as another revision of that skill and afterwards see every revision on record.

For this, the Claude platform's Skills API has version endpoints nested beneath each skill. Create Skill Version is a **POST** request to `/v1/skills/{skill_id}/versions`. List Skill Versions is a **GET** request to that same path.

```
POST /v1/skills/{skill_id}/versions
GET  /v1/skills/{skill_id}/versions
```

Daniel puts his skill's ID in place of `{skill_id}`, because both calls identify the skill whose versions are involved. The trailing `/versions` segment matters: a POST to plain `/v1/skills` is Create Skill, a separate operation. After posting to the versions path, he switches the method to GET to list the skill's versions.